Seeing an API key, and not a person or service account, as the `actor` of a row in Claude's beta Usage and Cost Analytics API means no identity stood behind those requests. That is how legacy workspace keys are reported. Traffic attributed to a user or service account while `api_key_id` still names a key is what personal keys and service account keys produce, since each acts as its linked identity. All three key types put their ID in `api_key_id`.